Mei maintains a Claude Code plugin that logs often, changes environment variables and compiles WebAssembly. A customer will run it on organization-managed machines, and she wants to know what extra work those calls involve there.

On such machines the built-in `sec-default` mod is seated, and it hooks `ui.log`, `env.get`, `env.set`, `session.identity`, `session.info`, `session.redact` and `wasm.compile`. As a result, each such call by any plugin runs a chain, meaning the hooks on that event in order.

Some calls carry more. An `env.set` from outside the organization's tiers waits on the policy read, which is the read of managed settings, and so does each `tool.offer` that runs a chain. A `wasm.compile` carries its bytes as base64. One exception helps her: where the copy built into Claude Code is the only plugin that hooks `env.get`, a `$.env.get` call runs no chain.